**Call order with async tools in Claude Managed Agents**

Async tools, which let an agent in Claude Managed Agents call its tools from scripts, give no guarantee that calls awaiting confirmation start in the order they were made. A call that you allow can start while an earlier call still waits. For example, if call A and then call B both need confirmation and you allow B first, B can begin with A still pending. Plan for any order. Managed Agents is in beta and uses the header `managed-agents-2026-04-01`.